Claude Desktop on third-party (3P), the deployment mode that uses an inference provider you configure, can export session activity to your own OpenTelemetry collector. By default the export is metadata only, and prompt and tool content is an explicit opt-in. If you turn on skill scanning, the export also carries records of scan results, and a record's summary can quote the skill or plugin. In Claude Desktop 20.3155.0 or later, it also carries users' ratings of Claude's replies, along with the comments that users type.